Legal teams that want to know whether a vendor's AI terms fit their governance positions need to look at several points: whether the vendor trains on their data, what liability applies, how model changes are handled, and whether the terms agree with the team's AI policy. Those terms may sit in an agreement, in an addendum or inside terms of service. Anthropic's anthropics/claude-for-legal repository on GitHub has a skill for flagging these points, named vendor-ai-review, which belongs to the ai-governance-legal plugin.